# Grading the outputs of an Agent Skill eval

Each test case in an Agent Skill eval carries assertions, which are verifiable statements about the output. Grading is the step in which every assertion is evaluated against what the run actually produced and marked **PASS** or **FAIL**. Each verdict comes with specific evidence, and that evidence quotes or refers to the output itself. An opinion alone does not count as evidence.

Two kinds of grader are available. The simplest is an LLM that receives the outputs together with the assertions and evaluates them one at a time. Some assertions can be settled by code, such as whether a file is valid JSON, has the correct row count, or exists with the expected dimensions. A verification script suits those better, because scripts are more reliable than LLM judgment on mechanical checks and can be reused in later iterations.

The standard for passing is strict, and the output gets no benefit of the doubt. Suppose an assertion reads "includes a summary" and the output has a heading titled "Summary" followed by one vague sentence. That earns a FAIL, since the label is present and the substance is missing.

Results for a run are stored in `grading.json`. Its `assertion_results` array has one entry per assertion, with `text`, a boolean `passed` and `evidence`. A `summary` object gives `passed`, `failed`, `total` and `pass_rate`. This shortened example shows two of four entries:

```json
{
  "assertion_results": [
    {
      "text": "The output includes a bar chart image file",
      "passed": true,
      "evidence": "Found chart.png (45KB) in outputs directory"
    },
    {
      "text": "Both axes are labeled",
      "passed": false,
      "evidence": "Y-axis is labeled 'Revenue ($)' but X-axis has no label"
    }
  ],
  "summary": { "passed": 3, "failed": 1, "total": 4, "pass_rate": 0.75 }
}
```